**Q: What's the actual sequence for getting a Claude Managed Agent from "bug fixed" to "pull request open on GitHub"?**

There are three steps, and they use different tools:

1. Edit the files inside the `github_repository` mount, the repo that's attached to the session on disk.
2. Push the branch using the `bash` tool.
3. Open the PR by calling `create_pull_request`, a tool on the GitHub MCP server.

Step 3 is the one that needs extra setup. A `github_repository` mount is filesystem-only, so it can't open a pull request by itself, and the agent has to declare the GitHub MCP server as well. Both pieces need credentials at session setup: an `authorization_token` for the repo mount and a vault credential for the MCP server.